Recomputing "now minus 4 hours" before each page request is a mistake when a job pages through Security posture activities in the Compliance API Activity Feed. The start of the look-back window should be worked out one time, as the run begins, expressed in UTC and URL-encoded. Later pages of that run reuse it along with identical filters and sort order. In parameter terms, `created_at.gte`, `activity_types[]` and `order` hold the same values for the whole run.